**`hold_key` by itself triggers the `confirm` requirement**

`hold_key` is one of three keyboard tools in the Claude SDK computer toolset (beta, Python and TypeScript). The other two are `type` and `key`. A driver is the class you write to operate the desktop, and if it implements even one of the three, it must receive a `confirm` callable, the function that approves or refuses calls. Otherwise the constructor raises a configuration error. The only exception is a driver whose `configs` turns those tools off.

```python
# MyDesktop is your driver class, confirm your approval function
desktop = MyDesktop(display, confirm=confirm)
```